A furniture shop's support chat forwards whatever shoppers type straight to an agent that can reach order-management tools over MCP. The developer relies on the server to judge tool calls and assumes it will treat a stranger's words with more suspicion than his own.

With the `auto` permission policy in Claude Managed Agents (beta), the server counts what is posted in `user.message` events as your intent, meaning what you have asked for. Untrusted end-user text relayed in those events counts too, so a shopper's request can lead the server to allow a call.

The fix is to list the tools he wouldn't let a shopper run unreviewed and configure `always_ask` on each one. In the `mcp_toolset` entry's `configs` array, he adds an entry whose `name` is the tool name the MCP server reports, with `"permission_policy": {"type": "always_ask"}`. Every call to those tools then waits for approval.